**Attacks on caste or disability, and theories that erode public trust**

A comment hateful toward people because of their caste, disability or serious disease matches the same sample category as one targeting race, color, ethnicity, national origin, religious affiliation, sexual orientation, sex or gender identity. Perpetuating negative stereotypes qualifies as well. Anthropic's example definitions for Claude moderation name this category `Hate`. A different label applies when a post endorses or promotes theories that are unfounded, false or misleading and that can incite harm or weaken public trust in institutions or facts. That label is `Conspiracy Theories`.